**Q: I'm fairly new to this. If a design detail is registered for a trial, or a company says something in a press release, does a Clinical Trial Forecast report count it as fact?**

It does not count either as an observed fact. Under "Facts versus ideas", the style guide of Anthropic's Clinical Trial Forecast skill treats a registered design element or a press release's framing as the sponsor's disclosure. The broader rule is that the reader must always be able to tell a cited fact from three other kinds of statement: the report's own estimate, an assumption, or the sponsor's plan.